A data analyst named Hana is staring at the sign-in screen in her VS Code chat panel. Her IT team told her to "log in through the company's Claude server," and she can see buttons for a claude.ai subscription and for Anthropic Console, but she isn't sure which matches what IT meant.

Neither of those is the right one. Her company runs a Claude apps gateway, and in the Claude Code VS Code extension the button for that kind of sign-in carries the label **Cloud gateway**. Hana clicks **Cloud gateway** to begin, then goes on to verify the gateway's identity and finish in her browser with her work account.

Gateway sign-in from the chat panel needs Claude Code v2.1.316 or later, and the gateway URL must already be set on her machine.